Before sending Claude's calls to an MCP server or an OAuth authorization server through a Claude Enterprise MCP tunnel, an administrator may ask where the tunnel's protection ends. The answer comes in two parts, since a tunnel protects some things and others remain. That distinction between what is protected and what is left over defines the security model for MCP tunnels, which has its own reference topic alongside Configuration, Network requirements, and Limits and credentials.